A logistics company is scripting the setup that keeps its Claude workspace's safety records in its own Google Cloud bucket. The platform engineer plans to reuse the everyday credential from the route-planning app and wonders whether it will do.

The feature is customer-owned storage in Enterprise Frontier Safeguards (EFS), which is in beta. It keeps a workspace's Sealed Safety Data in a bucket in your own cloud account. When you set it up on Google Cloud Storage through the Admin API, every request must use an access token with the `org:admin` scope.

The scope is one of two conditions. The account that the token belongs to must also have the admin role. The engineer should therefore get an `org:admin` access token for an account holding that role and use it for each request in the script.